**A coworker told me Claude can work inside the browser and fill out forms for you. Is that true?**

Your coworker is right. The product is Claude in Chrome, which brings Claude into your browser. In its November 20, 2025 article about the Claude apps, Anthropic said Claude in Chrome can handle forms, extract data and automate repetitive steps. Anthropic listed it as one of the ways Claude meets users where they work, next to Claude on mobile and Claude's connections to tools such as Notion, Canva, Slack, Linear and Figma.